**Q: On GitLab, `/ship` in Claude Code stopped short of pushing and said `A permission rule or a hook in this session applies`. What does that refer to?**

On GitLab, Bitbucket, or Azure DevOps, it means one of two things. Either a permission rule asks about a command such as `git push`, or a hook on shell commands comes from a source such as managed settings, an agent, or a skill.

If Claude offers to push after its review, accept. Then open the merge request or pull request and type `/steward`, which starts a watch, meaning Claude's ongoing work on a request that's already open. If no offer comes, push the branch yourself. Be aware that some hooks block a watch too.